**Safe to branch on exception wording from Claude?**

*After a decade of API work I know string matching is fragile, but our legacy handler maps OpenAI error sentences to internal codes. How much survives a move to Claude via the OpenAI SDK?*

The structure survives and the sentences don't. Anthropic's OpenAI SDK compatibility layer keeps its error format consistent with the OpenAI API, so the errors have the shape your handler expects. The detailed message text, however, is not equivalent to OpenAI's, which makes a table keyed on OpenAI's wording unreliable for Claude API errors. Use the messages only for logging and debugging, and take them out of your program's control flow.